Terraform is one way to run the setup file for customer-owned storage on Amazon S3, the Enterprise Frontier Safeguards (beta) feature that keeps Sealed Safety Data in your own cloud account. The file requires Terraform 1.5 or later, with version 5 or 6 of the AWS provider. Save it in an empty folder, since Terraform loads each `.tf` file it finds there. Before applying, check that this command shows the AWS account for your bucket:

```bash
aws sts get-caller-identity
```